**Timeline: a client review with Claude for Financial Advisors**

This sequence shows one possible order in which an advisor might use Anthropic's Claude for Financial Advisors plugin and related Claude tools around a client review.

**Days before.** Working in Excel with Claude for Microsoft 365, the advisor pulls custodian and portfolio data into the review and updates plan assumptions without breaking formulas. Proposal or cash-flow models can be built there from scratch, and PowerPoint, Word and Outlook are supported too. A firm on Google Docs, Sheets and Slides would open the Claude for Google Workspace side bar to bring in account history, live numbers and data from its sources.

**The day before.** A `/pre-meeting` prompt produces one prep document containing the client record, open items, portfolio and plan snapshot, a 10-minute read according to Anthropic. In Slack, a teammate tags @Claude through Claude Tag, which is in beta, to pull details ahead of the review. It picks up the team's context, its answer is visible to everyone, and its tool access is set by admins.

**After the meeting.** Claude drafts a CRM note, the follow-ups the advisor committed to and the opportunities it heard. A single approval from the advisor lets Claude write the approved items to the CRM. Claude Tag can also turn a thread into follow-up tasks or flag what needs an advisor's call.

**Before client-facing text goes out.** The compliance workflow pre-checks the draft against the SEC Marketing Rule, suggests rewording and disclosures, and flags items for the chief compliance officer (CCO). It returns a clean redraft and a working file for the CCO. The firm's review still follows, since the pre-check is not an approval.